URL parameters sent to a third-party website might be kept by the publisher of that website. This remains possible when the request comes from Claude through the Claude API and the tool is set up to be eligible for Zero Data Retention (ZDR). The caveat applies to the web fetch server tool: a ZDR-eligible setup does not prevent publishers from retaining parameters in the URLs Claude fetches from their sites.